**Q: A colleague sent me Anthropic's "Building Effective AI Agents: Architecture Patterns and Implementation Frameworks". I've built single-agent systems for a while, and I assume it's only about multi-agent setups. Is that right?**

No, its scope is wider than that. Anthropic describes the guide as covering three things. The first is real-world use cases. The second is architecture patterns, which run from single agents through to multi-agent orchestration, meaning the coordination of several agents. Single-agent designs are part of the range, with multi-agent orchestration at the other end of it. The third is a decision framework for matching the right pattern to a use case, which addresses the question of which architecture to choose for a given project.